**`Origin` header validation in a C# MCP server**

The `Origin` header must be validated by servers under the Model Context Protocol (MCP) transport specification, yet the MCP C# SDK doesn't check it. Middleware registered with `app.Use` fills the gap and protects against DNS rebinding: a request to the MCP path with a non-empty, unlisted `Origin` gets `403`. Here `serverOrigin` is `http://localhost:3000` and `mcpPath` is `/mcp`. The `AllowedHosts` setting lists the host names the server doesn't reject.

```csharp
string[] allowedOrigins = [serverOrigin];
builder.Configuration["AllowedHosts"] = "localhost;127.0.0.1;[::1]";

var app = builder.Build();

app.Use(async (context, next) =>
{
    var origin = context.Request.Headers.Origin.ToString();
    if (origin.Length > 0 && context.Request.Path.StartsWithSegments(mcpPath)
        && !allowedOrigins.Contains(origin))
    {
        context.Response.StatusCode = StatusCodes.Status403Forbidden;
        return;
    }
    await next();
});
```